# Troubleshooting: Azure DevOps clones with SSH remotes in Claude Desktop

**Applies to:** Claude for Government and Claude Desktop on third-party (3P), in chats and tasks.

**Situation:** A user has Claude run `git` against an Azure DevOps repository, and the clone reaches it over SSH.

**Cause:** Git over SSH to Azure DevOps will stop working in Claude Desktop chats and tasks. The date to be ready by is January 4, 2027.

**Fix for the user:** Set up HTTPS credentials for Azure DevOps. Then change the clone's remote, the address Git uses for the hosted repository, to the repository's `https://` URL. Repeat the remote change in every clone, since one update doesn't carry over to the others.

**Fix for the administrator:** Check the list of allowed hosts. A list that allows the SSH host for Azure DevOps should also allow the host named in the `https://` URL. For a repository URL on `dev.azure.com`, that is the host to add. For one on a name like `your-org.visualstudio.com`, add that name.

**Where to make the change:** Claude for Government calls the list **Allowed network hosts**, found in the admin portal under **Settings > Config > Sessions and access**. It can differ by organization and directory group, so confirm the list that applies to the affected user. On 3P, the setting is `allowedEgressHosts`, which an older configuration may still call `coworkEgressAllowedHosts`.

**One more check on 3P:** If the Azure DevOps entry ends in `:22`, allow the HTTPS host on port 443.